**How to show a Zoom Contact Center video session on iOS and handle rejoin**

These steps follow "iOS Service Patterns", an example file in the contact-center skill of the partner-built Zoom plugin in Anthropic's knowledge-work-plugins GitHub repository. The file's Swift snippets for the Zoom Contact Center iOS SDK cover context setup, chat, video, scheduled callback and video rejoin. Two of them concern video.

**Step 1: prepare the video service.** Build a `ZoomCCItem` for the video channel, get the service, set its delegate, and initialize it if its status is still `.initial`.

```swift
let item = ZoomCCItem()
item.sdkType = .video
item.entryId = videoEntryId

let video = ZoomCCInterface.sharedInstance().videoService()
video.videoDelegate = self
if video.status == .initial {
    video.initialize(with: item)
}
```

**Step 2: put the interface on screen.** Call `fetchUI`. The view controller it hands to the closure is optional, so unwrap it before pushing it onto the navigation controller. The plugin's chat and scheduled callback patterns present their interfaces with the same lines.

```swift
video.fetchUI { vc in
    if let vc { self.navigationController?.pushViewController(vc, animated: true) }
}
```

**Step 3: forward opened URLs for rejoin.** Implement `application(_:open:options:)`, which receives the URL that the app was opened with and returns a `Bool`. The rejoin pattern passes that URL to the root view controller, `rootVC`, which handles rejoining the video session, and returns the result of that call directly.

```swift
func application(_ app: UIApplication, open url: URL, options: [UIApplication.OpenURLOptionsKey: Any] = [:]) -> Bool {
    return rootVC.handleRejoinVideoOpenURL(url)
}
```